# Two pools of usage on a Claude subscription

Since June 15, 2026, a Claude subscription separates interactive work from programmatic work and pays for them from different places. Before that date, running the Claude Agent SDK or the `claude -p` command counted against a plan's usage limits. Starting on that date, neither one counts toward those limits.

**The first pool: subscription usage limits.** These limits kept the same size through the change. They are reserved for interactive use of Claude Code, Claude Cowork, and Claude. A person typing into Claude Code in a terminal or IDE, or chatting with Claude on the web, desktop, or mobile apps, draws on them exactly as before.

**The second pool: the Agent SDK credit.** This is a separate monthly amount that eligible users on Pro, Max, Team, and Enterprise plans can claim. It refreshes with the billing cycle and pays only for Agent SDK usage, which takes four forms:

1. The Claude Agent SDK running in the user's own Python or TypeScript projects.
2. The `claude -p` command, which is Claude Code's non-interactive mode.
3. The Claude Code GitHub Actions integration.
4. Third-party apps that authenticate with the user's Claude subscription through the Agent SDK.

The boundary runs through Claude Code itself. An interactive session in the terminal belongs to the first pool, while `claude -p` belongs to the second. The credit cannot be spent on interactive Claude Code, on Claude conversations, on Claude Cowork, or on other features that draw from usage credits.

One group sits outside the arrangement. Claude Platform accounts that use an API key receive no Agent SDK credit.